An IT administrator at an architecture firm hears from staff who want to save their Claude conversations and project material before their laptops are swapped. The firm runs Claude Desktop on third-party (3P), which keeps this data on each device.

The export feature covers this need. The administrator turns on two settings under `claudeAiImport`: `exportEnabled`, which lets users export their data to a zip file anywhere they can save files, and `enabled`, which must also be on, because `exportEnabled` works only when `enabled` is on.

Staff need a warning along with the feature. The zip file isn't encrypted, and any passwords or API keys written in sessions, project files, memory, or other exported content are copied as they are. Users should keep the file private, import only their own exports, and delete every copy once they no longer need it.